Update External Storage, a beta organization endpoint of the Claude API, can be called with curl against `api.anthropic.com`. The request below renames the storage identified by `$EXTERNAL_STORAGE_ID` to "x". It sends a JSON body, the version and beta headers, and the API key as a bearer token in the `Authorization` header.

```bash
curl https://api.anthropic.com/v1/organizations/external_storage/$EXTERNAL_STORAGE_ID \
    -H 'Content-Type: application/json' \
    -H 'anthropic-version: 2026-10-21' \
    -H 'anthropic-beta: efs-2026-10-01' \
    -H "Authorization: Bearer $ANTHROPIC_API_KEY" \
    -d '{
          "display_name": "x"
        }'
```